**What examples in a prompt do for Claude**

Examples included in a prompt reduce misinterpretation of the instructions, and they lead to more accurate outputs from Claude. This benefit is the reference answer to one question in the evaluation set of the Claude Cookbook guide "Retrieval augmented generation". The guide was published on July 2, 2024, and its questions and reference answers were written for Claude 3-era models, so the claim describes prompting those models.